During a tidy-up, a workspace administrator at an architecture practice finds a plugin marketplace ID and needs to learn whether it belongs to the firm or to one employee. The read-only `owner` attribute of the `anthropic_beta_plugin_marketplace` data source, in the Anthropic Terraform provider (public beta), identifies the organization, or the member whose personal plugin marketplace it is.

It has two nested attributes. `owner.organization` represents a marketplace that the organization owns, and its schema lists no fields beneath it. `owner.user` represents one member's personal marketplace, and it contains `user_id`, a string holding the member's User ID.

```hcl
data "anthropic_beta_plugin_marketplace" "found" {
  marketplace_id = var.marketplace_id
}

output "owner" {
  value = data.anthropic_beta_plugin_marketplace.found.owner
}
```